**Q: Does any email with a day or date in it count as scheduling for inbox-manager?**

No. The inbox-manager skill in Anthropic's Small Business plugin distinguishes a scheduling thread from a mere mention of a date. Its own pair of examples shows the line: "Can we do Thursday at 2" is scheduling, while "We finished Thursday" is not. The first proposes a time; the second only reports when something happened. The difference affects handling, because for a real scheduling thread inbox-manager drafts a reply, names any calendar conflict, and leaves the draft waiting for the owner without booking, accepting, or declining anything.